**`project_ids[]` and the sessions a listing omits**

`project_ids[]` changes which new-projects-experience sessions the Claude Compliance API's remote session list (Claude Enterprise) returns. Omit it, and the list skips two groups: sessions begun before the Compliance API covered these projects for your organization, which the filter does list, and runs of the project's Claude Code scheduled tasks that have a session of their own. One gap exists either way: sessions that started before November 13, 2026 can be left out whether or not you filter.